A test engineer is asked to look over a bug fix and a small switchable feature submitted together to the Anthropic SDK for Rust. The existing tests pass, and he wants to know what else to ask. REVIEW.md, the review instructions in Anthropic's anthropic-sdk-rust repository, gives him three questions, each tied to a finding it ranks as Important.

First, does behavior still change with the PR's feature switched off? If it does, he reports it. Second, is there a test that fails before the behavior change and passes after it? A behavior change without such a test is reported, so tests that passed both before and after don't count. Third, does the repaired logic exist more than once in the code? A fix made to one copy of logic that exists more than once is reported too.